**Tracking Apple App Attest credential exchanges**

When an attested mobile device presents an Apple App Attest assertion and tries to trade it for Anthropic API credentials, the Claude Compliance API logs the attempt. For correlating the entry with an API request, the Anthropic API request identifier can appear in `request_id`, though that field is optional and may be null. In the list returned by `GET /v1/compliance/activities`, these attempts carry the type `platform_app_attest_authentication`.